"Remove from team" takes a person out of a Claude Team or Enterprise organization. To reach it, go to Organization settings > Members and click the menu button to the right of the member. Owners and Primary Owners can't use it on themselves, so another Owner or Primary Owner has to remove them. On a Team plan, the option to remove members from that page is no longer available after the plan is cancelled.